**If a delete is permanent, is it also complete?**

*I read that Compliance API deletes are irreversible, so I'm assuming one successful call wipes everything tied to that item. Fair?*

Only the first half holds. In the Claude Compliance API, available to Claude Enterprise organizations, a successful delete of a chat, file, project document, or whole project is permanent, with no recovery window. Permanence doesn't mean completeness, though, because some related content can remain. Deleting a chat leaves the code artifacts Claude created in it, which need Delete code artifact. Delete file leaves the copy that a chat with code execution on keeps for running code. Delete project leaves a classic project's Cowork scheduled tasks, which the task's owner can delete in claude.ai.